# Worked Example: Rolling Out a Google Drive Connector in Claude Enterprise

Consider a company on Claude Enterprise, Anthropic's plan for giving employees access to Claude. Its administrator wants the sales team to use the Google Drive connector. Connectors link Claude to systems such as Gmail, Google Drive, and Slack to give it context.

**1. Approve the connector.** Under Claude Enterprise's connector governance, admins decide which connectors are available org-wide. The administrator approves Google Drive.

**2. Set tool permissions.** Admins also set per-tool permissions, so the administrator configures permissions for the connector's individual tools.

**3. Decide who gets it.** In Claude Enterprise, the groups, roles, and capabilities that admins define determine exactly which people can use which products and connectors. The administrator uses them to give the sales team access to this connector.

**4. Account for existing permissions.** A sales representative now asks Claude about documents in Google Drive. Connectors respect the permissions users already have in the underlying systems, so the representative's existing Google Drive permissions still apply.

**5. Review activity afterward.** Claude Enterprise offers two APIs for looking at usage. To gauge uptake across the company, the administrator uses the Analytics API, which reports adoption and engagement data in aggregated form. To retrieve activity logs, chats, files, or projects programmatically, the administrator uses the Compliance API.